**Q: Two things are tripping me up in the anthropic-sdk-python tests. A harmless-looking warning failed my run, and I can't work out how to update the snapshots. What am I missing?**

The failure comes from the pytest configuration. The anthropic-sdk-python repository runs pytest with `filterwarnings = error`, which treats warnings as errors, so any new warning fails the suite.

Snapshots need the `-n0` flag because the suite runs under xdist. Refresh them through the test script:

```sh
./scripts/test --inline-snapshot=fix -n0
```

HTTP snapshots take one more flag, `--http-record`:

```sh
./scripts/test --inline-snapshot=fix -n0 --http-record
```